An operations engineer has been handed a compiled bot and asked to write a launch script for it. Running it with only a room name printed a usage line and exited, and she wants to know what it expects.

The example bot for the Zoom Video SDK on Linux, from the Zoom plugin's "Session Join Pattern" guide, takes `<session_name> <user_name> <jwt_token> [session_password]`. The first three are required: when `argc < 4`, it prints the usage text and returns 1. The JWT is the signed token needed to join. The password is optional, and an empty string is used when it is left out:

```cpp
const char* sessionPassword = (argc >= 5) ? argv[4] : "";
```

Her script can call it either way:

```bash
./ZoomVideoSDKBot "test-session" "Linux Bot" "$JWT_TOKEN"
./ZoomVideoSDKBot "test-session" "Bot" "$JWT_TOKEN" "password123"
```